**You already own a 256-bit AES or large RSA key in Azure**

A key that matches a supported type (256-bit `oct-HSM`, or `RSA-HSM` or `RSA` at 3072 bits or larger) can serve as Claude's customer-managed encryption key (CMEK) with no new key being made. It still needs the organization tag, Anthropic's service principal and the role assignment. The tagging part, which also restricts the key to wrap and unwrap and replaces the current version's tags, is done from Cloud Shell or the Azure CLI with `set-attributes`:

```bash
az keyvault key set-attributes --vault-name <your-vault-name> --name <your-key-name> \
  --ops wrapKey unwrapKey --tags anthropic-org-<ORGANIZATION_UUID>=true
```